The head of legal at an insurance company asks Gareth, the IT administrator, to get all forty people in her department working from the same Claude setup that one senior lawyer already tailored. Gareth doesn't want to email a file around and hope that everyone installs it.

The lawyer can hand the customized plugin, a package of skills and connectors rewritten for the team, to Gareth. As an admin, he can add the plugin for the organization. On Enterprise plans, he can also give it to one group, so everyone in the legal department gets the same pre-configured version.

Giving a plugin to a single group depends on being on an Enterprise plan. Gareth should also tell the lawyers that people can't edit a plugin their organization manages.